**Getting Claude to dig deeper on its own**

A wedding planner hands Claude a messy vendor comparison and wishes it would work through more of the job by itself before replying. For quick date lookups, she wants the opposite.

The control she needs is the effort setting, available in Claude Chat and Cowork. Effort decides how thoroughly Claude works through a task on its own before it returns an answer. It is not a fixed amount of work: Claude still scales what it does to the problem it receives, so a small question remains a smaller job than a large one. Effort moves that baseline higher or lower.

She can raise effort for the vendor comparison, giving Claude more room to try approaches and verify them, and lower it for the lookups, steering Claude toward doing less.